Seven Excel error values are checked in every cell of a workbook built by Anthropic's discounted cash flow skill: #DIV/0!, #N/A, #NAME?, #NULL!, #NUM!, #REF! and #VALUE!. The same run also recalculates each formula on each sheet through LibreOffice. Both jobs are done by `recalc.py`, the `xlsx` skill's script, which the dcf-model skill in the anthropics/financial-services repository calls on its Excel models.